Writing ten short vertical clips in one afternoon, a candle seller wants a template she can reuse instead of composing each prompt from scratch. The QuickDesign skill in the quickdesign plugin (anthropics/claude-plugins-community) supplies a compact skeleton for Seedance 2.0 Reference-to-Video, where `@Image1` is the first reference photo:

```
@Image1 in the same exact setting throughout.
<one-sentence action/state for this segment>.
He/She/The person says: "<verbatim quoted speech for this segment>".
No music score. No subtitles or on-screen text.
Vertical 9:16 format.
```

She fills in one sentence of action and the exact words to be spoken. When a clip in user-generated-content (UGC) style involves several products, the skill expands the skeleton so the held item is tied to additional reference photos, `@Image2` and `@Image3`:

```
@Image1 in the same setting. The held product matches @Image2 / @Image3 exactly.
<action>. He/She says: "<script>".
No music score. No subtitles or on-screen text.
Vertical 9:16 format.
```